Switching between five programs wears down a structural chemist: one viewer for protein shapes, another for molecules, a third for papers, and a separate editor for writing. When a plot needs a change, he has to dig out the script himself.

In Claude Science, Anthropic's research product within Claude, he can inspect proteins, alignments, genomic tracks, chemical structures and PDFs in their native form, with no extra installation. He can write up results next to the analysis that produced them, with rendered previews of Markdown and LaTeX, two text formats used for documents. To change a plot, he annotates the figure to request an edit or ask a question. The Claude Science agent then reads the code that produced the figure and edits it directly.